`input_schema` is the part of a Claude Messages API tool definition that describes the tool's arguments. It sits beside `name` and `description`. For the example tool `get_weather`, it declares an object with one property, `city`, of type string, and lists `city` under `required`, which makes the argument mandatory.

```json
{
  "name": "get_weather",
  "description": "Get the weather forecast for a city.",
  "input_schema": {
    "type": "object",
    "properties": { "city": { "type": "string" } },
    "required": ["city"]
  }
}
```